**Claude Fable and Claude Mythos on Google Cloud**

Claude Fable and Claude Mythos each come in three versions on Claude Models on Google Cloud (Anthropic managed). The Mythos models are in limited availability.

| Version | Claude Fable | Claude Mythos (limited availability) |
| --- | --- | --- |
| 5.2 | `claude-fable-5-2` | `claude-mythos-5-2` |
| 5.1 | `claude-fable-5-1` | `claude-mythos-5-1` |
| 5 | `claude-fable-5` | `claude-mythos-5` |

These are the same IDs that the Claude API uses.